**Plugins connect and disconnect while a session runs, so I edit the `tools` array on the fly. Is there a way to do that without losing Claude's earlier reasoning?**

Yes, there is an append-only form. On Claude API models with preserved thinking, such as Claude Fable 5.2, each `thinking` block's `signature` records the set of `tools` in force, so changing that set mid-conversation invalidates replayed thinking. To avoid that, signal the change with `tool_addition` when you add a tool and `tool_removal` when you withdraw one, with the entry left in `tools`. When a plugin disconnects, for example, send a `tool_removal` and leave its definition in the array instead of deleting it.